**The first line of `/list-agents` used to be my session's name and now it's gone. I'm on Remote Control. How do I get it back?**

While a Claude Code session is connected to Remote Control, `/list-agents` omits that first line unless you typed the name at this terminal since launching or last resuming the session, either with the `--name` flag or with `/rename` and the name. To make a name appear, go to that session's own keyboard and run `/rename` followed by a name that isn't in use:

```text
/rename api-worker
```

That gives the session a name that shows up in the `/list-agents` output.